Linked billing, in beta on the Claude API, takes the cost of customers' Claude usage off a product developer. A customer that has its own Claude organization can link it to the developer's product, and the requests that the developer marks as customer-paid are then charged to that organization. The feature is intended for products whose users are mostly Claude Platform customers already, such as a company that pays Anthropic for its own Claude usage. Being prerelease software, it can change during the beta and might not suit production use.